To print why a Claude API request was refused, PHP code first confirms that a refusal happened and then confirms that details are present. With the Anthropic PHP SDK, that means comparing `stopReason` to `'refusal'` and checking `stopDetails` against null in a single condition, before reading either field.

```php
if ($message->stopReason === 'refusal' && $message->stopDetails !== null) {
    echo "Category: " . $message->stopDetails->category . "\n";
    echo "Explanation: " . $message->stopDetails->explanation . "\n";
}
```